The figure "35 controllers as of SDK v6.7.2" heads the list of controller getters for the Zoom Windows Meeting SDK in the Zoom plugin of Anthropic's knowledge-work-plugins repository. The same architecture guide also gives the number as 35+, and it expects further controllers in later versions, so the count is tied to v6.7.2. These controllers, one per meeting feature, are all reached through the meeting service interface, `IMeetingService`.